MCP tunnels on Claude Platform are each created in a workspace. Two views are filtered accordingly: the **MCP tunnels** list in the Claude Console and the MCP server picker for Claude Managed Agents both display just the tunnels of the current workspace. The limit on tunnels works at a different level, since the cap of 10 active tunnels counts across the entire organization.